Fatima wrote a configuration check that rejects any identifier not starting with `routine_`. It now refuses the value that she copied from claude.ai, which starts with `trig_`, and she assumes that she grabbed the wrong string.

She copied the right one. In the experimental Claude Code routine fire endpoint, which starts a run of a routine saved in Claude Code on the web, the identifier goes in the path:

```http
POST https://api.anthropic.com/v1/claude_code/routines/{routine_id}/fire
```

The `routine_id` path parameter is a string, and despite its name the value is prefixed `trig_` rather than `routine_`. It is included in the URL that the modal window shows when an API trigger is added to the routine. Fatima fixes her check to expect `trig_`, or simply stores the full URL from that window.